# Decision guide: where should an MCP Events callback URL point?

In webhook mode of the MCP Events extension (SEP-3415, created 2026-10-05, status Final), a client registers `delivery.url` and the server POSTs HMAC-signed events to it. The right target depends on what stands between the internet and the code that checks the signature.

**Requests reach your code with no transport-level login.** Point the callback straight at the receiver. The URL must use `https`.

**A load balancer or ingress ends TLS first.** This is allowed: intermediaries MAY terminate TLS. Because the signature covers the raw body and timestamp, nothing in verification needs TLS to run end to end.

**Something demands credentials before routing.** Examples are an API gateway that wants `Authorization: Bearer`, a cloud endpoint that requires a platform-issued identity token, and an mTLS-only mesh. Application code verifies the HMAC after routing, so the signature cannot get a delivery past such a gate. Use a forward proxy under the tenant's control: it offers the MCP server a public endpoint, terminates HMAC, and then re-authenticates downstream by whatever means the internal network needs.

**You hoped the server would send a token for you.** It cannot under this extension. SEP-3415 offers no bearer token pass-through, no OAuth client-credentials grant and no OIDC identity tokens attached on the tenant's behalf. These may be considered in a future revision if deployment experience warrants it.

**You want to restrict callers by address.** Treat that as defence in depth, not as the security boundary. Look for the `egressIpRanges` array of CIDR strings in `remotes[].extensionsInfo["io.modelcontextprotocol/events"].webhooks` on the Server Card, which a server MAY publish (the location depends on ext-server-card#55). Servers lacking a card SHOULD document ranges out of band. If stable ranges are unobtainable (serverless, dynamic NAT), relying on HMAC alone suffices.